**What knobs exist for trimming the prebuilt tools in Claude Managed Agents? Short version, please.**

There are two kinds. The first is on/off control: enable all the tools of `agent_toolset_20260401` at once, or toggle each one with `enabled: true/false`. This entry keeps the toolset on but disables `write` and both web tools:

```json
{
  "type": "agent_toolset_20260401",
  "default_config": { "enabled": true },
  "configs": [
    { "name": "write", "enabled": false },
    { "name": "web_fetch", "enabled": false },
    { "name": "web_search", "enabled": false }
  ]
}
```

`default_config` applies to all tools, and `configs` holds the per-tool overrides. The second kind is domain control for the web tools: `allowed_domains` and `blocked_domains` restrict `web_search` and `web_fetch` once you enable them.